Yuki, a video editor, wants to unhook her Claude account from Slack while she's away on a long shoot. She'd like to know whether her team's channels will go quiet and whether her old chats disappear.

Claude Tag, which runs Claude in Slack, lets her do this herself: she selects **Disconnect** in the Claude app's **Home** tab in Slack. That removes the link between her Slack and Claude accounts and revokes the tokens Claude Tag held for her.

Claude keeps responding in channels. One-to-one direct messages and her personal connectors stop working for her until she reconnects. Her earlier direct-message conversations, the notes Claude kept for them, and channel work she started aren't deleted by this step. Those go with the workspace, for example when an Owner disconnects it from Claude Tag.